The operations team behind a food-bank volunteer scheduler wants a log line each time a roster lookup fails. The TypeScript app should otherwise carry on and let Claude deal with the failure.

The TypeScript SDK's tool runner (beta) normally sends tool errors straight to Claude. Calling `await runner.generateToolResponse()` in the `for await` loop exposes the results before they go out. Call it when `stop_reason` is `tool_use`, skip string `content`, and look for `tool_result` blocks with `is_error` set.

```typescript
const runner = client.beta.messages.toolRunner({
  model: "claude-opus-5-6",
  max_tokens: 1024,
  tools: [rosterLookup],
  messages: [{ role: "user", content: "Who covers Saturday morning?" }]
});

for await (const message of runner) {
  const result =
    message.stop_reason === "tool_use" ? await runner.generateToolResponse() : null;

  if (result && typeof result.content !== "string") {
    for (const block of result.content) {
      if (block.type === "tool_result" && block.is_error) {
        console.error(`Tool error: ${JSON.stringify(block.content)}`);
      }
    }
  }
}
```

`rosterLookup` is the app's tool. Replacing the `console.error` call with `throw new Error(...)` would stop the loop.